`agent`, the parameter of `client.beta.sessions.create` in the TypeScript SDK for Claude Managed Agents, has three accepted forms. It can be a bare agent ID, or an object of type `"agent"` that carries both the ID and the version:

```typescript
agent: agent.id
agent: { type: "agent", id: agent.id, version: agent.version }
```

The third form is `agent_with_overrides`. It replaces the agent's `model`, `system` or `tools`, and the replacement applies only to the session being created. All three forms depend on an agent that was created beforehand.